**Suppose I run the entire Managed Agents service myself, not just the sandbox. Does anything still go to Anthropic, and how do I sign up?**

Yes, by default it does. The offering is called self-hosted Claude Managed Agents. You run the whole service and store agents, sessions, and session history on your own infrastructure, which goes further than a self-hosted sandbox, where you run only the workspace in which tools execute. Even so, each model request by default still sends the conversation history and tool results to Anthropic. To request access, contact your Anthropic account team. Claude Managed Agents is a beta feature.